**Q: Would I need separate agents for research, number crunching and writing up a spreadsheet, or can one do the whole chain in Claude Managed Agents?**

A single agent can combine those capabilities in one run. Take an agent that tracks prices and plan changes for a company's SaaS tools. On each run it searches the web for current pricing pages, checks for plan tier changes, and flags new features that might affect contracts. Next it runs a cost analysis in Python inside the sandbox, the isolated container where Claude works. It then uses an Excel spreadsheet skill and writes an executive summary, and it can finish by posting a link to Slack and creating a review task in Asana through MCP servers.